Lucia, a university librarian, keeps a reading list on how AI companies describe their training data. One entry pointed to Anthropic's "Notice on Model Training", and a student reported being unable to find a document under that title.

The document has a new name. In the Privacy Policy changes announced for September 28, 2025, whose effective date later moved to October 8, 2025, Anthropic updated its "Notice on Model Training" and renamed it the "Non-User Privacy Policy". Lucia should change her entry to the Non-User Privacy Policy. Because Anthropic updated the text as well as the title, any passages that she copied from the older notice, first published with the December 17, 2024 Privacy Policy update, are worth checking against the renamed version before she quotes them again.